**`service_tiers[]` on Get Token Usage By Dimension**

`service_tiers[]` is an optional filter of `GET /v1/organizations/analytics/usage`, the beta Claude API endpoint that reports token usage by dimension. It limits the report to specific service tiers and accepts six values: `batch`, `flex`, `flex_discount`, `priority`, `priority_on_demand` and `standard`. To break the usage out into per-tier values, add `group_by[]=service_tier` to the request.

```
GET /v1/organizations/analytics/usage?starting_at=2026-03-01T00:00:00Z&service_tiers[]=batch&service_tiers[]=standard&group_by[]=service_tier
```